**Staying at `xhigh` or `max` for a big deliverable**

Sometimes measurement shows that a long output from Claude Fable 5.1 is better at `xhigh` or `max` effort, and the developer decides to stay there. The request then needs enough token room and less drafting during thinking. Shorter thinking comes from a note placed last in the user message that tells the model about its token limit; the reduction is large on prose and code requests. Enough room comes from the `max_tokens` parameter, which should be sized for thinking plus reply and not merely for the reply.